**Q: Do I need to hook up my own monitoring stack before trying the SRE breakout in agent-sdk-workshop?**

The SRE agent breakout in Anthropic's `agent-sdk-workshop` comes with mock data for its scenario, so the investigation runs on that. There are five kinds:

- **Service status** gives health state, dependencies and recent deploys.
- **Alerts** list what fired recently.
- **Metrics** are generated time-series data.
- **Runbooks** include RB-001, which matches the checkout incident.
- **Past post-mortems** let the agent check whether the problem has happened before.

Together these supply the clues that the agent needs to investigate the checkout service's error-rate alert and advise the human on-call.